**Q: I assumed the Zoom plugin's meeting export example makes one request and stops at 300 meetings. Is that how it behaves?**

No, it keeps requesting pages. The `exportMeetingsToCSV` example in the usage reporting guide of the Zoom plugin for Claude wraps its request in a `do...while` loop. The token starts as `null`, each response's meetings are appended to an array, the token is replaced with `response.data.next_page_token`, and the loop ends once no token comes back. The value 300 is the size of each page.

```javascript
const meetings = [];
let nextPageToken = null;

do {
  const response = await axios.get(
    'https://api.zoom.us/v2/report/users/me/meetings',
    {
      params: {
        from: fromDate,
        to: toDate,
        page_size: 300,
        next_page_token: nextPageToken
      },
      headers: { 'Authorization': `Bearer ${accessToken}` }
    }
  );

  meetings.push(...response.data.meetings);
  nextPageToken = response.data.next_page_token;
} while (nextPageToken);
```